GitHub, Slack, Sentry, Grafana, and Splunk make up a typical multiserver setup, and together their tool definitions can occupy roughly 55k tokens of Claude's context window at the very start. A single request usually calls for just 3–5 tools. Loading that handful on demand, instead of the whole library, typically removes more than 85 percent of the definition overhead. On Claude Platform this is the job of the tool search tool, supported on Claude 4.5 and later models.